Claude Opus 5.6 and Claude Opus 5.5 share a single fast mode rate limit. Fast mode refers to Claude API requests sent with `speed: "fast"`, which are limited separately from standard requests. The sharing holds on platforms where both models have fast mode, and there the fast mode traffic of the two models counts against the same limit.